**Q: Why would some Pipeline rows in my asset-comps map show just a name and a stage? Also, what goes under Withdrawn/Failed?**

That is the intended format. In the asset-comps skill from Anthropic's anthropics/life-sciences repository, Pipeline is one table, latest stage first, with columns for drug and company, mechanism, stage, key data and timeline. A program already described higher in the map gets only its name and stage. The exception is a program in a group row of the Main rivals table, where several programs share one row: its Pipeline row carries its cited figures.

Withdrawn/Failed is also one table. Its columns are drug and company, what happened and why, and the lesson for the subject asset, the drug being analysed. Both tables have source links in the cells.